Landscape designers write proposals in Word and count plants in Excel, and the developer of their quoting tool wants Claude to check one against the other. Attaching those files as they are won't fit the Claude Messages API `document` block, the content block for PDFs and plain text, because it does not support .docx or .xlsx files.

The route for both formats is to convert the file to plain text and include that content directly in the message. The plant list goes in this way, and so does a proposal that contains only words.

A proposal with garden photos or layout sketches calls for different handling. A .docx file that contains images should be converted to PDF first. Claude's PDF support has built-in image parsing, and the PDF also allows citations. The converted file can be uploaded through the Files API as `application/pdf` and referenced in a `document` block.